**Q: I just came across the Dart and Flutter plugin for Claude. I assume the MCP server that comes with it is hosted in the cloud somewhere, so nothing runs on my machine. Is that right?**

No, that is mistaken. The server included in the Dart and Flutter plugin for Claude is the Dart MCP Server, and it runs on the user's own computer. The plugin's listing in the Claude plugin marketplace labels it "Runs on your computer." The Dart MCP Server is one of two parts that the plugin installs. The other part is a set of Flutter/Dart Skills, such as dart-add-unit-test and dart-fix-runtime-errors.